**Q: I came across something called @quickdesign/cli while browsing Claude plugins. What is it, and where does it come from?**

@quickdesign/cli is the command-line interface for QuickDesign (quickdesign.io), distributed as an npm package. Its README says it was built so that anyone, or any Claude Code agent, can drive the full QuickDesign stack from a terminal.

That README sits in the `quickdesign` folder of Anthropic's `anthropics/claude-plugins-community` repository on GitHub, a read-only mirror of the community plugin marketplace. The repository is marked deprecated: its notice says it will be archived and then deleted, and it directs people to claude.ai/plugins instead. The notice also warns that plugins installed from that marketplace may stop loading and should be installed again from claude.ai/plugins.